Network secrets are keys you add to a cloud environment, the saved configuration that a Claude Code cloud session runs in. They are stored outside the session's sandbox. When the session sends a request that matches, the key is attached after the request has left the session. Network secrets exist in Anthropic-hosted environments only; a self-hosted environment doesn't have them.